**Hidden attestation comments: three places that do not show them**

A hidden attestation comment, meaning one that the Security posture page in claude.ai withholds because of the organization's data-handling settings, is unreadable to the whole organization. Nobody there can read it on the page. The report downloaded from the page does not make it readable either, and neither does the Compliance API. The comment nonetheless stays stored with its attestation.